Developers using Chrome tell Andre that the Claude apps gateway's `/device` sign-in page goes nowhere after they submit it. His company uses Azure AD federated to ADFS, so the login hops to a second host along the way.

The `/device` page carries a `Content-Security-Policy: form-action` directive that limits where its form may lead. The gateway already allows `'self'` and the origin of the discovered `authorization_endpoint`, but Chrome enforces `form-action` against the entire redirect chain, which includes the ADFS host.

Andre's fix is the `form_action_origins` field in the `oidc` block of `gateway.yaml`, where he lists every origin that the authorization request may redirect through:

```yaml
oidc:
  form_action_origins: [https://adfs.example.com]
```

Hub-spoke Okta and corporate SSO interceptors create the same kind of second hop and take the same fix.